**Q: Should I give our admins a heads-up before I start storing Security posture data from the Compliance API?**

Yes, tell the people who attest before you collect anything. Attesting means recording, on the claude.ai Security posture page, how the organization stands on a security control, and the Compliance API reveals who did it. Activity Feed activities caused by a person carry that person's user ID and email address at the time, plus the IP address and user agent of the request. The results endpoint can also expose a user ID in `attested_by`.

All of these values are personal data. The copies you keep in a SIEM or data store outlive the person's membership, so they remain after that person leaves the organization.